**Cleanup, corrections and quiet arrivals in Slack**

Theo manages events and uses Claude in his company's Slack. He has a leftover planning canvas that Claude made, he finds crossed-out corrections hard to read, and he hesitates to add Claude to a 300-person channel in case it announces itself.

The Claude Code 2.1.299 release (October 14, 2026) covered all three for Claude in Slack, listed as Claude Tag:

- Claude gained the ability to delete a canvas it created in a channel when someone asks it to.
- Claude began correcting a message it got wrong by editing it in place and adding a short "Edited" note, instead of striking through the old text.
- Claude began joining channels with more than 100 members quietly, with no intro message.

Theo can ask Claude to delete its canvas, and adding Claude to the 300-person channel produces no introduction.